**Typing the details of a blocked skill read**

Mei-Ling maintains typed error classes for a real estate startup's backend. She is adding a case for the failure in which a custom skill cannot be decrypted, and she needs to know what the nested extra information on that error looks like.

In the Claude platform's Skills API, that failure is `skill_read_blocked_undecryptable`, sent with HTTP status 409. It arises when a custom skill named in the request is stored under an encryption key state the workspace cannot currently decrypt. The error has a `details` field whose type is the object `SkillReadBlockedUndecryptableErrorDetails`:

```
details: SkillReadBlockedUndecryptableErrorDetails
  error_code: "skill_read_blocked_undecryptable"
```

Inside `details`, the object carries `error_code` with the value `"skill_read_blocked_undecryptable"`, the same string as the error's own `error_code`. Mei-Ling can model `details` as a type with that `error_code` field fixed to this string.